Picking Claude's requested call out of a Claude Messages API response means filtering `response.content` by block type. This Python SDK snippet takes the first match and reads the tool's name, its arguments and the call's identifier:

```python
call = next(block for block in response.content if block.type == "tool_use")
print(call.name, call.input, call.id)
```

For a weather question sent to `claude-opus-5-6` with a `get_weather` tool defined, the name can be `get_weather` and the input `{"location": "San Francisco, CA"}`. The object that holds these three values is the `tool_use` block.